Deactivating a user, managing webinar registrants and panelists, downloading a cloud recording, pulling usage reports, managing Team Chat channels, routing Zoom Phone calls, controlling Zoom Rooms devices, scheduling meetings and getting AI Companion meeting summaries, transcripts or AI-generated content all fall under one interface. Users can also be created, updated and deleted there. The partner-built Zoom plugin in anthropics/knowledge-work-plugins, through its `build-zoom-rest-api-app` skill, lists these capabilities as key features of the Zoom REST API.